**process-doc**

`process-doc` documents a business process and is included in the Operations plugin for Claude. Its outputs are flowcharts, RACI (a chart of who is responsible, accountable, consulted, and informed), and SOPs (standard operating procedures). The marketplace description says to use it when formalizing a process that lives in someone's head, building a RACI to clarify who owns what, or writing an SOP for a handoff or audit.